**`awsRegion` in the TypeScript `AnthropicBedrock` client**

`awsRegion` chooses the AWS region that the TypeScript `AnthropicBedrock` client uses when calling Claude on Amazon Bedrock. Without it, the SDK reads the `AWS_REGION` environment variable, and if that is not present, it defaults to `us-east-1`. The TypeScript client does not read `~/.aws/config` for the region. This differs from the Python `AnthropicBedrock` client, which does consult that file. An explicit region is set like this:

```typescript
import AnthropicBedrock from "@anthropic-ai/bedrock-sdk";

const client = new AnthropicBedrock({ awsRegion: "us-west-2" });
```